The AgentPhone connector lets an agent, or a person working in Claude, buy a dedicated phone number on the fly, choosing either a US or a Canada number. With that number in hand, the agent or user can send messages, receive them, reply to them and place voice calls. Every one of these actions happens through tool calls, and the calls carry full conversation context.